The `thread_not_found` value appears in `error.details.error_code` on a 404 error from the Claude Messages API. It applies to message threads, a beta feature in which the API keeps a conversation so that later requests send only the new messages. A request that gets this error is handled by sending the full conversation again and starting a new thread. That step needs every earlier message, so the application has to hold its own copy of the conversation the whole time, even while the API is also storing one.